**Q: I maintain a house-rules file that nobody but me can write to, and I revise it while sessions are live. Do I overwrite the old copy in the history?**

Leave the old copy where it is. An instruction file that only you, the operator, control may go in a `role: "system"` message on a Claude model that accepts system messages. Load it once, then append each updated version as the file changes. On models with preserved thinking, such as Claude Opus 5.5, rewriting the earlier copy would invalidate the thinking that followed it.

A file that your user expects Claude to follow can go in a user message. If your user wouldn't expect Claude to trust a file, because other people can edit it, send its text only in a `tool_result` block.